The RingCentral plugin is a listing in the Claude marketplace on claude.com that lets users work with RingCentral phone and RingCentral Team Chat. According to its listing, the plugin covers three kinds of work. Users can review calls, voicemail, SMS and faxes. They can find colleagues. They can also manage messages, tasks, notes, events, teams, webhooks and Adaptive Cards.